Indirect prompt injection refers to hidden instructions that reach Claude inside content such as files, transcripts and web pages. A non-promptable Claude offering, one whose limits are enforced by the product, needs protection against it as part of limiting instructions. Two steps apply: follow Anthropic's guidance on indirect prompt injection, and connect only the tools and data that the task needs.